**Five mistaken beliefs about data during a rollback**

Each belief below can cost work or files when self-hosted Claude Managed Agents returns to an earlier release.

*"Idle cleanup only removes files that nobody wants."* Idle cleanup deletes a session's `/workspace` files once the session has been idle for a set time. On 0.17.x or earlier, and after any restore of a database backup, those can be files that you still need.

*"I'm only redeploying, so cleanup can stay on."* A redeploy, which starts the old release on the migrated database, can end in a restore. Turn cleanup off for every rollback, and do it in the old and the new release's files so that either one starts with it off.

*"Sessions with async tools will carry on."* If you used async tools on 0.20.0, those sessions' turns can fail on the old release. Before redeploying, let each one finish on 0.20.0 and archive it.

*"Files API outputs can be fetched afterward."* The old release can't serve them. While 0.20.0 runs, stop assigning work, let sessions complete and download what you need. Clients then drop the `self-hosted-files-2026-12-09` beta, which the old release can refuse.

*"A Docker Compose stack can come down right away."* Idle sandboxes need time to save their memory store files. Take `CMA_SANDBOX_MAX_IDLE` from the new `.env`, add 1 minute, and wait that long, which is 2 minutes with the defaults. Then stop the sandboxes and the rest of the stack in the new Compose directory:

```bash
docker compose stop sandbox
docker compose down
```

In the old directory, `docker compose up --build -d` starts the stack and waits for the server to be ready.